**Q: Odd thing happened today. I have Anthropic's Small Business plugin installed, and a connector search showed the same tool twice, one of them with "small-business:" in front. Which one is Claude supposed to use?**

The discovery file of the plugin's build-connector skill covers this case. A `ToolSearch` hit may come back twice: once as the business owner's own entry and once as the plugin's `small-business:<name>` registration. Those two results are a single connector. The skill tells Claude to use whichever entry is authorized, and to use the owner's entry if both are authorized. The file points to `shared/connector-neutrality.md`, under the heading "One connector, two registrations", for this rule.